**Was this tool call already approved before the disconnect?**

The way to find out in Claude Managed Agents (beta) is to search the session's events for your earlier `user.tool_confirmation`. Do this check before sending another confirmation after a reconnect. The tool call event itself won't settle the question. A call you allowed looks the same on that point as one you never answered, since its `evaluated_permission` goes on reading `ask` after approval.